`MaintenanceRole` creates `anthropic-efs-${RoleDigest}-maintenance` in Anthropic's Enterprise Frontier Safeguards (EFS) CloudFormation template for a customer-held Amazon S3 bucket; RoleDigest is the stack's 20-character value. Under `slab/`, `media/` and `slab-manifest/`, and the same folders below `safeguards-data/`, its `ReadWriteSoftDeleteRetentionPrefixes` statement allows:

```yaml
Action: ["s3:GetObject", "s3:GetObjectVersion", "s3:PutObject", "s3:DeleteObject", "s3:AbortMultipartUpload", "s3:ListMultipartUploadParts"]
```

The role also reads inventory reports under `inventory/` and `safeguards-data/inventory/`, and reads the bucket's configuration and policy. `s3:DeleteObjectVersion` is absent, so the role never removes an object version.